**Working with long PDFs in Claude Code**

As of February 3, 2026, `@` mentioning a PDF longer than 10 pages in Claude Code no longer inlined the document into context; a lightweight reference came back instead. Version 2.1.30 also made it possible to read a chosen range, such as pages 1 through 5, written as `pages: "1-5"`. That range goes in the Read tool's `pages` parameter.